**The `anthropic.custom_tool_use <name>` span**

`anthropic.custom_tool_use <name>` is the OpenTelemetry span for your own function executing under the Claude Python SDK's tool runner, `client.beta.messages.tool_runner()`. It has kind INTERNAL and `gen_ai.operation.name=execute_tool`. Tool span names consist of the tool kind, a space, then the tool name, as in `anthropic.custom_tool_use get_weather`. With content mode on (`traces.content_mode` set to `content`), `gen_ai.tool.call.arguments` holds the tool's input and `anthropic.tool_result.content` holds its output. SDK tracing is in beta, so these names can change between versions.